A user researcher has a long history of recorded interviews. Sometimes she recalls only a participant's name, sometimes only the company, and sometimes just a remark from the middle of a recording. She wants to know what kinds of lookup a meeting tool gives Claude.

Grain's listing in the Claude marketplace includes these search and retrieval tools:

```
search_persons
search_companies
search_meetings
search_recording_segments
citation_search
search
fetch
```

Four of the names state their target: `search_persons` for people, `search_companies` for companies, `search_meetings` for meetings and `search_recording_segments` for segments of recordings. The list also has `citation_search` and two general tools, `search` and `fetch`. Her three starting points line up by name with the person, company and recording segment tools. According to the listing, Grain captures and transcribes meetings on Meet, Zoom, Teams, Slack and more.